Choosing RDS or Aurora for a project in Anthropic's archived long-horizon coding agent demo means adding VPC configuration in CDK, and choosing ECS or App Runner in place of Lambda means writing new deploy workflows. Both requirements follow from the default pipeline's assumption that the backend consists of Lambda, API Gateway and DynamoDB. They are stated as a CI/CD note in `BUILD_PLAN_TEMPLATE.md`, the build plan template of the riv2025-long-horizon-coding-agent-demo repository.